**I enabled memory for our Claude organization, but staff say it isn't remembering anything. What did I miss?**

There are two switches. An Owner turns memory on for the organization under Organization settings > Capabilities, but it remains off for each person until they enable it themselves under Settings > Memory. Ask staff to do that so Claude keeps your organization's context between chats. This works the same way on Team and Enterprise plans, with some conditions. Memory isn't available with HIPAA or public-sector agreements. On Enterprise, your retention setting affects memory, so settle retention before turning memory on. And if you later consider turning memory off for the organization, first check Anthropic's memory article for what happens to saved memory.